**`matcher` and `if` combinations that can't allow a Monitor command**

A Claude Code hook's `matcher` and `if` field together decide how it treats shell commands started with the Monitor tool. If the matcher includes Monitor or is omitted while `if` names Bash, the hook gets the Monitor call's own input, yet `allow` and `updatedInput` have no effect. A `Bash` matcher without Monitor (v2.1.314 or later), paired with `Bash(tail *)` or no `if`, delivers a Bash call, and those two outputs again do nothing. The same `Bash` matcher paired with an `if` naming Monitor keeps the hook from running.